The names bedrock-mantle and bedrock-runtime refer to the two endpoints that Amazon Bedrock offers for reaching Claude. An endpoint is the web address that your code sends its requests to. Both lead to Claude, but they aren't interchangeable: some Claude models are available only on bedrock-runtime, and AWS recommends that endpoint for most new apps. If you're starting a new app, consider bedrock-runtime before bedrock-mantle.